**Fetching National Weather Service data from a Ruby MCP tool**

Calls to the National Weather Service API at `https://api.weather.gov` in the Ruby weather example for the Model Context Protocol go through `Net::HTTP`, carry a `User-Agent` header and `Accept: application/geo+json`, and use a 30-second read timeout. An unsuccessful HTTP response or a raised exception yields nil. The method doing this is `make_nws_request`. It shares a module with `format_alert` (alert text) and `error_response` (error results), and tool classes pull that module, `HelperMethods`, in like so:

```ruby
class GetAlerts < MCP::Tool
  extend HelperMethods
end
```